**Q: We're designing a research assistant on the Claude API. One lookup is slow, and Claude should get on with other steps meanwhile. Which approach fits?**

Choose async tools, the Messages API feature that lets Claude keep working while a slow tool runs, and write the tool-use loop by hand.

The SDK tool runner is the wrong fit for this design. That beta helper automates the request, tool execution and result cycle, but it doesn't support async tools, so Claude waits for the result of each tool before going on. If Claude calls the feature's wait tool under the runner, the reply is an unknown-tool error such as `Error: Tool 'wait' not found`. Your tool function can't report "still running" either. The runner suits applications where waiting on every tool is acceptable.